**What runs when a subagent's model isn't permitted**

A Claude Code subagent whose configured model is blocked gets a replacement model. For a blocked family alias such as `opus`, the first choice is the newest version of that family still allowed, provided the provider supports that substitution. Failing that, Claude Code turns to `CLAUDE_CODE_SUBAGENT_MODEL` when it is set, applying the same rules to its value. The last choice is the main conversation's model, or for a nested subagent the model of the one that spawned it. This sequence is triggered by an `availableModels` allowlist in settings and covers subagents other than `web-fetch`.